Delight.ai, which builds customer support AI agents, reported a shorter fix cycle after adopting Claude Code. Fixing, testing, and redeploying a production agent issue, such as wrong pricing or incorrect legal language, used to take about a week and now takes one or two days at most. Clara Park of Sendbird's AI/ML team said the week was mostly manual work: every AI engineer kept their own Python notebook for generating test conversations and labeling them. The time dropped after the team integrated everything into one tool that all the engineers use.